**Q: Custom components in the claude-agent-sdk-demos email agent can only show up inline, right? I wanted my calendar somewhere separate.**

Inline is only one of three options. The UI State and Components Specification for the email agent in anthropics/claude-agent-sdk-demos lists flexibility as a benefit of its architecture: components can be inline, panel or modal. A component in this design is a React component that renders UI state, the persistent data that actions and listeners update.

Your calendar could therefore be displayed as a panel or as a modal instead. Keep in mind that this is a specification: its implementation checklist lists "Create component panel system" and "Implement component renderer in chat" as unchecked items in the frontend phase.